A platform engineer named Tomas takes a screenshot of his parent organization's settings every Friday and compares it with last week's by eye. He would rather read a list of what changed.

The Compliance API gives him that list for the settings it reports. `GET /v1/compliance/activities` returns a `ParentOrganizationSettingsUpdated` object, with type `parent_organization_settings_updated`, when parent organization settings are updated. Its `parent_organization_id` names the parent organization, and its `updates` array holds the setting changes applied in that update.

Each entry in `updates` is one of four kinds:

- `Name`: the parent organization name.
- `ClaudeForIntuneBrowserSSOEnabled`: browser single sign-on for Claude for Intune.
- `MicrosoftLoginDomains`: verified email domains with Microsoft sign-in enabled.
- `ComplianceKeysDisabled`: the setting that stops owners and admins from creating API keys with compliance access.

Because `updates` is an array, Tomas's script should loop over it rather than read one entry.